# Troubleshooting: Fast Mode in Claude Managed Agents

These entries concern the `speed` setting in the `model` parameter of agent creation in Claude Managed Agents (beta). Fast mode is requested with `speed: "fast"`.

## Setting `speed: "fast"` returns an error

Look at the model first. Fast mode was removed from Claude Opus 4.7 and Claude Opus 4.8, so a configuration that pairs either model with `speed: "fast"` errors. Drop the setting, or move the agent to a model that supports it.

## Unsure whether a model and platform pair supports fast mode

Support depends on both. In Managed Agents it looks like this:

| Model | Where `speed: "fast"` works |
| --- | --- |
| Claude Opus 5.5 | Claude API; Claude Models on Google Cloud (Anthropic managed) |
| Claude Opus 5 | Claude API only |
| Claude Opus 4.7, Claude Opus 4.8 | Removed; returns an error |

An agent running on Claude Models on Google Cloud (Anthropic managed) should therefore use Claude Opus 5.5 if it needs fast mode. The table covers Managed Agents, so check Messages API requests and other platforms separately.

## The agent runs at standard speed

Check how `model` was passed. A bare string always selects `standard` speed, and only the config object has room for `speed`. In Python the two forms look like this:

```python
# String form: standard speed
model = "claude-opus-5-5"

# Object form: fast mode
model = {"id": "claude-opus-5-5", "speed": "fast"}
```

That object is also where `effort` and `inference_geo` go, next to `id`. An example is `{"id": "claude-opus-5-6", "effort": "high"}`.